**Costs of a zoom tool**

A zoom tool, which lets Claude request a magnified crop of an image region, has two costs according to the Claude Cookbook recipe that builds it. Every zoom call adds a round-trip to the model, and every zoomed image consumes visual tokens. In return, accuracy improves on detail-bound questions, such as reading a tiny chart annotation. Developers should therefore expect higher latency and higher token usage when the tool is in the loop.